**`setRawDataResolution`**

`setRawDataResolution` sets the resolution of raw video in the Zoom Meeting SDK on Linux. It takes one `ZoomSDKResolution` value, and the Zoom plugin's Linux reference calls it on a video helper object named `videoHelper`. Five values are shown there, running from `ZoomSDKResolution_90P` at the low end to `ZoomSDKResolution_1080P` at the high end.

```cpp
videoHelper->setRawDataResolution(ZoomSDKResolution_90P);
videoHelper->setRawDataResolution(ZoomSDKResolution_180P);
videoHelper->setRawDataResolution(ZoomSDKResolution_360P);
videoHelper->setRawDataResolution(ZoomSDKResolution_720P);
videoHelper->setRawDataResolution(ZoomSDKResolution_1080P);
```